**Q: We have Slack, Gong and Figma connected. That's three platforms, so it should be plenty for Brand Voice discovery, right?**

It isn't enough, because all three are supplementary platforms. The `/brand-voice:discover-brand` command in Tribe AI's Brand Voice plugin for Claude Cowork classes Slack, Gong, Granola and Figma as supplementary, and Notion, Confluence, Google Drive, Box and Microsoft 365 as document platforms. When only supplementary ones are connected, the command tells Claude to stop and say: "You don't have any document storage platforms connected. Brand guidelines and style guides almost always live on Google Drive, SharePoint, Notion, Confluence, or Box. Please connect at least one before running discovery."